`hello-mcp` is the Docker Compose service that runs the sample Python MCP server in the Claude Platform MCP tunnels quickstart (research preview). It starts from `python:3.13-slim`, mounts `hello_server.py` read-only in `/app`, installs the `mcp` package and launches the script.

```yaml
hello-mcp:
  image: python:3.13-slim
  working_dir: /app
  volumes:
    - ./hello_server.py:/app/hello_server.py:ro
  command: sh -c "pip install --quiet mcp && python hello_server.py"
  restart: unless-stopped
```

The other two services, `mcp-proxy` and `cloudflared`, have the same `restart: unless-stopped` policy.